A client who borrows against his portfolio owns one fund, yet the raw data from his custodian shows it on two lines. His advisor wants a single line for the meeting handout.

Schwab lists a security once for each way it is held, so one holding can come back in more than one row. One row can be of type Cash and another of type Margin.

The Schwab read rules in Anthropic's Claude for Financial Advisors plugin tell Claude to return such rows as one holding. Claude adds the rows' quantities, market values and percentages together. It then says in `notes` which holdings it combined. The advisor gets one line for the fund, and the note tells her that the line is a sum of rows.